**We supply the TLS certificate ourselves for a Claude Enterprise MCP tunnel on Docker Compose. I was going to fingerprint `data/ca.crt` like everyone else. Right file?**

Not for your setup. An install that serves your own server certificate has its own procedure, and it holds on any deployment, Helm and Docker Compose alike. Locate the `ca.crt` of the certificate authority (CA) that signed the `tls.crt` deployed on this install. It might not be your newest CA. From the directory that holds that file, print its SHA-256 fingerprint:

```bash
openssl x509 -in ca.crt -noout -fingerprint -sha256 | cut -d= -f2 | tr -d : | tr A-F a-f
```

Match the 64 hexadecimal characters against **Certificates** on the tunnel's page. This applies to release 3.0.0 or later. On an older release, ask your Anthropic account team for the fingerprint and revoke nothing until then.